# The tools array of a Managed Agents agent on Amazon Bedrock

An agent in Managed Agents on Amazon Bedrock is created with `POST /anthropic/v1/agents`, a beta endpoint called with the header `anthropic-beta: managed-agents-2026-04-01`. The request's `tools` parameter lists the tool configurations that the agent can use. The parameter is optional, it holds at most 256 entries, and sending null has the same effect as sending an empty array.

Each entry in `tools` is one of four kinds:

1. **The built-in agent toolset.** This entry configures the built-in agent tools and turns groups of them on or off.
2. **An MCP toolset.** An `mcp_toolset` entry configures tools that come from an MCP server defined in the same agent's `mcp_servers` array. The link is mandatory in the other direction too, because a server that no `mcp_toolset` references is rejected.
3. **A custom tool.** The agent does not execute this tool. The API client does.
4. **The memory toolset.** This entry, with `type: "memory_toolset_20261030"`, supplies the tools for reading and writing memory stores attached to a session.

Custom tools differ in where the work happens. When the agent calls one, the call is delivered to the client as an `agent.custom_tool_use` event, and that event says what the client does next. An application that declares a custom tool therefore needs code that receives those events and runs the tool.

Two tools are unavailable on this platform. Amazon Bedrock does not support `web_fetch` or `web_search` for Managed Agents. The restriction is checked in the request: a `configs` entry (a per-tool configuration inside a toolset) that names either tool makes the request fail with a 400 error.